**Three kinds of reconfigure compared: what each touches in a Claude for Manufacturing profile**

The `onboarding` skill of the Claude for Manufacturing plugin stores a plant's setup in a Markdown config profile under the heading `## Plant context`, and the plugin's other skills read it by heading match. A reconfigure is a later change to that setup. The profile's contract, `config-profile.md`, governs it with one sentence: "Reconfigure never wipes unrelated configuration." It then gives three cases, which differ in how far they reach.

| What changed at the plant | What the reconfigure touches |
|---|---|
| The shift pattern | One site block |
| A system was newly connected | The connector lines, that system's line under `### Systems`, and the source clock table |
| The user supplied more documents ("here's more") | New rows in `### Documents read at setup`, plus only what the documents were confirmed to change |

The shift pattern case is the narrowest. In the contract's example profile, which lists the sites Fairview (default) and Brantford, new shifts at one site would mean editing that site's block and not the other's.

A new connection reaches three places. The connector lines are the fields `Connectors live` and `Connectors not live`. The `### Systems` section holds one line per category, such as ERP, CAD, CMMS and Documents, each with a state of `live (supported)`, `live (custom)`, `file` or `none`. The source clock table is the third place edited.

Extra documents work by addition. Each drop adds rows to the record of documents read, and an existing value elsewhere in the profile changes only where the documents were confirmed to change it.